**November 2026 post-compaction edit test: configuration**

The November 9, 2026 test of edits after a compaction was run by Anthropic on the Claude Messages API with Claude Opus 5.5 and Claude Fable 5.2. Its settings were:

- adaptive thinking at `high` effort
- no caching
- one tool defined, with `tool_choice` set to `none`
- `prefix_mismatch_behavior` set to `"error"`
- compaction at a token threshold, with a trigger of 50,000 tokens

The first request held about 55,700 tokens, which crossed the trigger and caused a compaction.